The Code of Conduct for anthropics/claude-for-financial-advisors, Anthropic's GitHub repository for its Claude for Financial Advisors plugin, applies to all project spaces. It names issues, pull requests and discussions, and extends to any other communication channels associated with the project. Its reach goes past those channels in one case: it also applies when an individual is representing the project in public spaces.